**Our OAuth app lists a scope called `org:billing_attribution`. Is that a typo for `billing:attribution`?**

It isn't a typo. The two names are separate OAuth scopes in Linked billing, the beta Claude Platform feature that lets your customers pay for the Claude usage in your product through their own Claude organization.

`org:billing_attribution` is the deprecated one. An OAuth app that was created before `billing:attribution` existed can still have it, so seeing it points to an older app registration. The difference matters for billing: a customer who approved only `org:billing_attribution` receives no token of their own. When you want a customer to have their own tokens, the scopes to ask for are `billing:attribution offline_access`.